Where does an organization admin's token go when Terraform runs? With the beta `anthropics/anthropic` provider on the Claude API, two settings deserve a check. One is the base URL stored in the `admin` profile of the `ant` CLI: if the profile existed before, it still has the URL of its first login. The other is the environment, where `ANTHROPIC_BASE_URL` may point at a proxy or gateway that could receive the `org:admin` token. Reset the stored URL after logging in, and, if the variable names such a host, strip it from each Terraform run:

```bash
ant profile set base_url https://api.anthropic.com --profile admin
env -u ANTHROPIC_BASE_URL terraform apply
```